# Design note: a plugin inventory across linked Claude Enterprise organizations

**Goal.** Collect plugins and marketplaces from every organization linked under one parent organization, using the read endpoints of the Admin API's Plugins API. The credential is a Compliance Access Key with `read:compliance_org_data`, which these endpoints accept while the Compliance API is on.

**Data collected.** For each organization the job lists plugin marketplaces and plugins. For each plugin it lists versions, installation settings and shares. It can retrieve an individual plugin, version or marketplace, and can download a version's files.

**Loop structure.** No single call spans the whole tree, because a Plugins API call reads exactly one organization. The job gets organization UUIDs from `GET /v1/compliance/organizations` and passes each linked organization's value as the `organization_id` query parameter. That parameter accepts the UUID or the `org_`-prefixed ID.

**Key selection.**

| Key | Behavior on Plugins API reads |
| --- | --- |
| Covers the parent organization | Reads the linked organization where it was created, or the one named in `organization_id` |
| Restricted to one organization | Reads only that organization |
| Has no organization of its own | Must pass `organization_id` on every call |

A restricted key cannot serve this job. The design always sends `organization_id`, which suits both remaining key types.

**Pacing.** Call volume grows with the number of organizations and plugins. The plugin reads are counted under the Admin API's rate limits rather than the Compliance API's, so pacing follows the Admin API's limits.

**Trace left in the Activity Feed.** Listing and retrieving are not recorded there. The single read that can be recorded is a download of plugin files from a member's personal marketplace, which appears as `claude_plugin_archive_accessed`. If the job downloads such files, its operators should expect those activities.